Before answering a Zoom REST API question, it helps to know whether the integration runs account-level automation or takes per-user actions, which endpoints it calls (meetings, webinars, recordings, users, reports, team chat), and whether its app type is User OAuth with authorization_code / PKCE or Server-to-Server OAuth. The partner-built Zoom plugin for Claude puts these three points among the questions to ask at the start, under the heading "Fast Routing Questions (Ask First)" in its rest-api skill's troubleshooting checklist.